# How to start the ip-legal cease-desist skill

The cease-desist skill belongs to the IP Counsel (`ip-legal`) plugin in Anthropic's anthropics/claude-for-legal repository on GitHub. It drafts or triages cease-and-desist (C&D) letters. These steps cover what happens before the legal work begins.

**1. Finish setup.** The skill tells Claude to load the practice profile first, from `~/.claude/plugins/config/claude-for-legal/ip-legal/CLAUDE.md`. When the file does not exist or still holds `[PLACEHOLDER]` markers, Claude is to stop and send you to `/ip-legal:cold-start-interview`. The skill depends on your enforcement posture, approval matrix and practice-area mix.

**2. Choose a mode.** The argument shape is `<--send | --receive> [context, counterparty, or path to incoming letter]`. All three of these invocations are valid:

```
/ip-legal:cease-desist --send
/ip-legal:cease-desist --receive ~/Downloads/incoming-cd-acme.pdf
/ip-legal:cease-desist
```

With no flag, Claude is to ask once: "Are we sending a cease-and-desist (you're asserting) or triaging one we received (you're defending)?" It then dispatches to the matching mode.

**3. Settle the matter context.** If `Enabled` under `## Matter workspaces` is `✗`, the skill uses practice-level context. If workspaces are enabled and no matter is active, expect to be asked to run `/ip-legal:matter-workspace switch <slug>` or to say `practice-level`.

**4. Check where the dispute is.** The skill assumes the jurisdiction declared in the matter or in the profile's `Registered in:` footprint. Should the infringing conduct, the counterparty or the forum lie elsewhere, Claude is to flag it before drafting, since the draft may not apply as written.